**Q: What comparisons does the Notion API allow on number columns? I also have one of those ID columns with a prefix and don't know how to filter it.**

Number columns have eight conditions. According to the Notion API reference in the notion-api skill of Anthropic's claude-tag-plugins repository, a `number` property, whose value looks like `{number: 42}`, supports `equals`, `does_not_equal`, `greater_than`, `less_than`, `greater_than_or_equal_to`, `less_than_or_equal_to`, `is_empty` and `is_not_empty`.

The prefixed ID column is a `unique_id` property, and its value has the shape `{unique_id: {prefix, number}}`. It uses number conditions as well. Either filter is sent in the `filter` field to `POST /data_sources/{id}/query`, keyed by the property's name and type.